Moving event deliveries to a new address means sending an update to `POST /v1/organizations/webhooks/{webhook_endpoint_id}`. If the address doesn't satisfy the endpoint field rules, Claude API organization webhooks (beta) respond with a `400`. Read the error message, since it explains the problem. An address already used by another enabled endpoint is a separate case that returns a `409`. The field being checked in both cases is `url`.